**How do I find the newest version of an Agent Skill? My code reads `latest_version` and expects a long timestamp.**

That field belongs to the beta shape of the Claude Skills API. With the `skills-2025-10-02` header, `latest_version` holds an epoch-microsecond string like `"1759178010641129"`.

Without the header, the pointer to a Skill's newest version is `latest_version_id`, and its value is a version ID like `"skver_01AbCdEfGhIjKlMnOpQrStUv"`. You can also resolve the newest version in a single call:

```
GET /v1/skills/{skill_id}/versions/latest
```

When you remove the header, both the field name and the value format change. Rename `latest_version` to `latest_version_id` in your code, and stop treating the value as a timestamp.